**What permission do I need to read the Access Transparency transparency log? I can't find a scope for it.**

There isn't a dedicated one. The transparency log, a beta feature of the Claude Compliance API that keeps a signed, append-only record of Access Transparency events, is read with a Compliance Access Key carrying the `read:compliance_activities` scope. That is the key and scope you already use for the Activity Feed.

It also works in the other direction. If a key can read an organization's Activity Feed, whether it belongs to that organization or to its parent, it can read the entire log. That access includes the event fields stored in entry bundles, which are the log's batches of leaf bytes.